**Which Design plugin skill fits the task**

When the job in Claude Cowork is to turn a design into a spec that developers can take over, the skill for it is `/design-handoff`. If the material is a pile of interview transcripts and the goal is themed findings with quotes to support them, the matching skill is `/research-synthesis`, which is already structured to cluster observations and pull quotes. The two skills ship together in the Design plugin.